**Q: Why doesn't the Claude for Manufacturing quote skill simply show me what we charged for the earlier job? If it's the same part, what else do I need?**

The quote-build skill holds that a comparable, meaning a similar earlier job at a known price, is misleading when presented without its differences. For each one, Claude is told to show what made it comparable and how the new job differs. The skill's own example is the same part at half the quantity, with a different finish and a material market eighteen months older. That is not the same job, and the estimator needs those four facts to weigh the earlier price.